**I had Claude delegate a long refactor to a subagent in Claude Code with auto mode on. It came back unfinished, and Claude mentioned that auto mode had stopped it. Is everything the subagent did thrown away?**

Its output isn't discarded. Auto mode in Claude Code can stop work after repeated responses for which the server returned no safety verdict, meaning the server-side review gave no usable answer about the requested actions. If a subagent is the one that reaches this limit, the subagent halts before its task is complete. Claude then gets whatever the subagent had produced up to that point, together with a note saying auto mode stopped it. That note explains what Claude told you, and you should treat the refactor as partial.